**GraphQL conventions in tres-rollup-rules**

The tres-rollup-rules skill in the TRES Finance plugin for Claude Code sends all of its GraphQL through the TRES Finance MCP connector, using the `execute` tool. When unsure about a query, Claude is to check it with `validate_query` first. The skill sets a strict naming rule: every variable key and nested input field must be camelCase, as in `internalAccountId` and `balanceFactor`, and never snake_case.